**Q: I'm new to the Claude API. Could someone show me a complete example of a custom tool definition?**

Here is a client tool, meaning one that your code executes, as it would appear inside the `tools` array of a Claude API request, such as a call to the beta `POST /v1/messages/count_tokens` endpoint:

```json
[
  {
    "name": "get_stock_price",
    "description": "Get the current stock price for a given ticker symbol.",
    "input_schema": {
      "type": "object",
      "properties": {
        "ticker": {
          "type": "string",
          "description": "The stock ticker symbol, e.g. AAPL for Apple Inc."
        }
      },
      "required": ["ticker"]
    }
  }
]
```

The tool is named `get_stock_price`, and its `input_schema` declares an object with one string property, `ticker`, which is listed as required. Notice that both the tool and its property carry a `description`.